A greenhouse-supply chatbot on Claude Haiku 5.5 started summarizing its long chats sooner, and costs fell steeply. The developer credits the smaller number of tokens sent and plans to promise the same percentage elsewhere.

Most of the drop has another cause. Claude Haiku 5.5 bills prompts over 100,000 tokens at long context prices, and a lower trigger for compaction at a token threshold on the Messages API (the prompt size at which earlier turns are summarized) can keep prompts beneath that line.

Anthropic repriced its October 21, 2026 Claude Haiku 5.5 test as if every prompt paid the prices for prompts up to 100,000 tokens. The default 150,000-token trigger would then cost $0.00206 USD per request instead of $0.00605 USD, and a 90,000-token trigger would save just 12%. The developer should check whether prompts cross 100,000 tokens before forecasting a similar saving.